To keep a SQL division from failing when the denominator is zero, the denominator can be placed inside `NULLIF` with `0` as the second argument:

```sql
NULLIF(denominator, 0)
```

An alternative is a safe division function supplied by the particular SQL dialect. These two approaches make up the "Division by zero" entry, fourth of six, in the debugging checklist that the `sql-queries` skill gives Claude. That skill is part of the Data Analyst plugin in Anthropic's anthropics/knowledge-work-plugins repository.